**How to prepare an MCP app widget for the Claude connector directory**

A widget is the interactive UI, such as a form or picker, that an MCP app renders inline in chat. The steps below come from the directory checklist in the `build-mcp-app` skill of the `mcp-server-dev` plugin (anthropics/claude-plugins-official), which lists what a remote MCP app must satisfy before submission.

1. **Make the background transparent.** The checklist gives this CSS:

   ```css
   html, body { background: transparent }
   ```

2. **Declare support for both color schemes** with this tag:

   ```html
   <meta name="color-scheme" content="light dark">
   ```

3. **Adopt the host's CSS tokens.** The host is the application that displays the widget, and `applyHostStyleVariables` is the required way to take on its tokens.

4. **Check contrast twice.** The widget needs WCAG-AA contrast in the light theme and in the dark theme.

5. **Limit the height.** Inline height may not exceed 500px, and nested scroll containers are not permitted.

6. **Size the controls.** Touch targets have a minimum of 44pt.

7. **Route outbound links through `app.openLink`.** This is the call the checklist requires for external links.

8. **Declare every link origin.** Each origin, for example `https://api.example.com`, goes into the connector's *Allowed link URIs* setting. Declaring the origin is what lets the link skip the confirm modal.

Steps 1 to 3 belong to the checklist's theming area, steps 4 to 6 to widget layout, and steps 7 and 8 to external links.